**Chunk overlap**

Overlap between chunks means that each chunk includes some characters from its neighboring chunks. In a RAG (Retrieval Augmented Generation) pipeline built with the Claude API, it is added to size-based chunking, the approach that splits text into strings of equal length. It addresses that approach's problems of cut-off words, lost context and headers separated from their content. The shared characters give each chunk better context and help preserve complete words and sentences.